`AWS_BEARER_TOKEN_BEDROCK` is an environment variable that must be unset when the Anthropic Terraform provider runs with `platform = "bedrock"`. Claude Managed Agents doesn't accept an Amazon Bedrock API key, so the provider stops if it finds the variable set. In this mode the provider authenticates with the AWS default credential chain, or with the profile named in `aws_profile`, and it also stops if those credentials belong to another account.